# Decision Guide: When to Use a chartkit Data Helper

chartkit, the kit behind the graphing skill in the claude-tag-data-viz plugin (repository anthropics/claude-tag-plugins), offers three small data helpers, each to be used only when it fits. That conditional use matches the skill's wider stance. Its rules under "Judgement, not flags" are described as the defaults of good charts, open to deviation when the data argues for it.

**Where did the labels and values come from?** If they were retrieved, load them from a file. The instruction here is firm: never retype them into a shell command, where the shell can run them.

**Does the timeseries skip calendar days?** Missing days mislead on a continuous axis, and the right response depends on what the gaps mean.
- If nothing happened on those days, call `zero_fill_days(pairs)` to fill them with zero.
- If the data was sampled sparsely, skip the helper, since zeros would then be the lie.

**Does the chart need a rolling average?** Use `rolling_mean(values, w)`. It is trailing, and the early points average whatever exists so far. For data that ends today, the skill warns against centering the average.

**Are bars drawn on a log scale?** Check whether any value equals the axis minimum, because such a bar gets zero height. `log_floor(values)` supplies a lower bound one decade down.

| Problem | Helper | Caution |
|---|---|---|
| Calendar gaps | `zero_fill_days` | Skip for sparse sampling |
| Rolling averages | `rolling_mean` | Do not center on data ending today |
| Zero-height log bars | `log_floor` | Use only when it fits |